**A retry loop that should read, not upload**

An upload script for Claude Platform's Plugins API may be tempted to send identical plugin files again when the content scan has not produced a result by its deadline. That is the wrong retry. The script should come back later and look at the existing version's scan once more. The deadline is the developer's own choice, 15 minutes for example, and after it has been reached several times with no change, the next step is to contact support. This rule covers scans whose state is still `processing`.